**`tool_result` and `toolUseId` in MCP sampling**

A `tool_result` block delivers a tool's output to the LLM in Model Context Protocol (MCP) sampling, where servers obtain generations via the client. It travels in a `role: "user"` message. Its `toolUseId` equals the `id` of the `tool_use` block that requested the call, and its `content` is an array:

```json
{
  "type": "tool_result",
  "toolUseId": "call_abc123",
  "content": [{"type": "text", "text": "Weather in Paris: 18°C, partly cloudy"}]
}
```

A user message with tool results MUST contain only tool results. The client must support `sampling.tools`. Sampling is deprecated as of protocol version `2026-07-28`, and new implementations SHOULD NOT adopt it.